**A `sandbox` attribute with zero `allow-` flags**

The `sandbox` attribute, left without any `allow-` flag, is required on the `<iframe>` that shows model-written HTML on a hand-written eval or hillclimb page in the `claude-api` skill's tooling. No other element may display such HTML. The markup travels in `srcdoc`, escaped the same way as any other attribute value:

```html
<iframe sandbox srcdoc="&lt;h1&gt;Model output&lt;/h1&gt;"></iframe>
```

A `sandbox` value that contains even one `allow-` flag breaks the rule.